Besides setting when files expire, `ReviewExpiryDays` (Terraform's `review_expiry_days`) determines how long earlier versions persist in a customer-owned Amazon S3 bucket for Enterprise Frontier Safeguards (EFS, in beta). A Safety Case file or team response that expires, gets replaced, or gets deleted stays as an earlier version for that many days again. Summaries are the exception, at 3 days or fewer. Deleting all versions of a file removes it at once.